To chart how Claude spreads across its Slack, a farming cooperative's developer wants monthly counts of places where it was added, reconfigured, or taken out. Today she asks regional managers by email.

The Activity Feed has four Claude Tag events for this life cycle. In their names, "agent" means a Slack channel or Slack workspace.

| Event | Recorded when a channel or workspace |
| --- | --- |
| `ccr_agent_created` | is set up |
| `ccr_agent_slack_binding_created` | is set up and tied to its Slack IDs |
| `ccr_agent_updated` | has a setting changed |
| `ccr_agent_deleted` | is removed |

Her chart counts `ccr_agent_created` for additions, `ccr_agent_updated` for reconfigurations and `ccr_agent_deleted` for removals. The events exist only for periods when the organization's Compliance API was on. They cover changes from claude.ai as well as the Claude Tag API, a beta open to Claude Enterprise organizations only.